`azureCloud` is an optional field in the `managedMcpServers` entry for the local Microsoft 365 connector, the server that Claude Desktop on 3P runs on each user's device. It accepts `global` (the default), `us-gov-high`, or `us-gov-dod`, and it selects the Microsoft Entra and Microsoft Graph hosts for GCC High and DoD. A Microsoft 365 GCC tenant keeps `global`. This entry targets GCC High:

```json
{
  "name": "Microsoft 365",
  "server": "microsoft365",
  "tenantId": "DIRECTORY_TENANT_ID",
  "clientId": "APPLICATION_CLIENT_ID",
  "azureCloud": "us-gov-high"
}
```